**contact-actions (Common Room plugin)**

contact-actions is a skill in the partner-built Common Room plugin in the GitHub repository anthropics/knowledge-work-plugins. It works on a set of contacts, which can be named people, a segment, a filter, or everyone showing a signal. The skill builds and cleans that audience and previews it, then enrolls the contacts in a sequence or Salesforce campaign, adds them to a call list, or exports them to the CRM. Results are reported for every contact, and the skill also checks how earlier runs went.